**Q: Plugins API or the Claude Tag Bundle plugins endpoints: which one for what?**

They do different jobs. The Bundle plugins endpoints control *which* plugins a Claude Tag Bundle loads into Claude's Slack sessions, a Bundle being the thing that gives Claude tools in the channels and workspaces it's attached to. Reach for them in three cases:

- You keep a version-controlled list of the plugins Claude should load in Slack.
- A pipeline needs to give a team a plugin.
- A plugin has to stop loading in Slack.

Uploading a plugin or changing what's inside it belongs to the Plugins API instead. The Bundle endpoints are part of the Claude Tag API, a beta for Claude Enterprise organizations only.